To avoid processing the same webhook twice, a production Zoom Team Chat or Chatbot integration should keep idempotency keys for its webhooks in persistent storage. Two other kinds of data belong there as well, each tied to one API: the Team Chat API's OAuth tokens and the Chatbot API's installation state. This three-item recommendation appears in the deployment guide of the partner-built Zoom plugin for Claude, in Anthropic's knowledge-work-plugins GitHub repository.